Having read about using AI responsibly, a window-cleaning business owner named Ivan wants to try it once from start to finish, but he isn't sure which file to begin with.

Claude Academy's AI Fluency for Small Businesses course offers a practice sequence for one complete Delegation-Diligence loop, meaning you decide what to hand to AI and then take responsibility for what comes back. The sequence uses your own real data:

1. Choose one real business document that you have already looked at and have some familiarity with, such as a sales report, customer feedback summary, or inventory list.
2. Prepare it safely for AI by making a copy and stripping details you wouldn't want outside your business.
3. Evaluate and own what comes back.

Ivan picks the customer feedback summary he read last week. Since he knows its contents, he can verify the AI's output against them.